The claude.ai scan retry, when claude.ai offers it for a plugin, picks its own target: the plugin's waiting version, or the served version if no version is waiting. No other version can be scanned this way. A release pipeline's new build is one example of a version outside its reach. The retry is one of two ways to get a new content scan of the same files, since the Claude Plugins API has no request for one.